A café owner had Claude Duet buy a box of ceramic mugs, and three arrived cracked. An assistant placed the order and a digital wallet paid for it, so she isn't sure whom to ask for her money back.

She should contact the store. For a purchase that Claude Duet makes with Link, Stripe's digital wallet, the store handles order status, delivery, cancellations, returns, damaged or incorrect products, and product refunds. Cracked mugs are damaged products, and the refund is a product refund.

Other problems go elsewhere. Link Support covers payment matters such as a duplicate or incorrect amount, and Anthropic's Support team is the contact if Claude Duet selected a different product, store, quantity, or option than she requested. Link is available only in Claude Duet, a research preview for Pro and Max plans in the US, and it requires a US payment method.